**My state machine for Managed Agents workflow runs flips to "paused" on the idle event and back on the running event. It handles budget pauses fine but drifts after `user.interrupt`. Why?**

The two cases carry different guarantees. In Claude Managed Agents (beta), with dynamic workflows turned on for the agent, a workflow run paused at the session's budget is reported by `workflow_run.status_idle`, and `workflow_run.status_running` is sent again when it resumes.

Interrupts are looser. A pause after an interrupt might not produce `workflow_run.status_idle`, and a resume after an interrupt might not produce `workflow_run.status_running`. Your state machine should tolerate either one being absent. Also note that `user.interrupt` stops the agent without ending any workflow run; a run's end is signaled by `workflow_run.status_ended`.